**Decision guide: matching a Power BI problem to a skill in Power BI Skills - Automations.app**

The Claude marketplace lists a plugin called Power BI Skills - Automations.app. It supplies Agent Skills that span Power BI semantic models, DAX, Power Query, refresh, security, report design, performance, governance, and marketing analytics. This guide starts from a symptom and points to the skill whose listed purpose matches it.

**Is the report slow?** Choose `power-bi-performance-diagnostics`. The listing says that it diagnoses Power BI report slowness with Performance Analyzer and tells apart four kinds of bottleneck: visual, DAX, model, and source.

**Is the report stale, or did a refresh fail?** Turn to `power-bi-refresh-triage`. Its stated scope is diagnosing semantic-model refresh failures, stale reports, gateway issues, and source changes in Power BI.

**Do the report's figures need checking against exported data?** The match is `power-bi-metric-reconciliation`. It is meant for reconciling Power BI reports on cost, conversion, revenue, and ROI with source exports and a metric contract.

**Does a ratio or a subtotal behave unexpectedly?** Pick `power-bi-dax-measures`. This skill is listed for drafting and debugging DAX measures, along with filter context, ratios, and subtotal behavior.

DAX shows up in two of these answers, in different roles. In `power-bi-performance-diagnostics`, DAX is one of four possible bottlenecks behind a slow report. In `power-bi-dax-measures`, the DAX measure is the thing being written or debugged.